An IT administrator at a logistics firm has been handed a zipped folder of plugins by a contractor. He wants to know from his terminal whether it would load into claude.ai, without connecting it to anything.

Validate Plugin Marketplace Archive in the Claude API does this dry run: it checks the `.zip` of a plugin marketplace directory without connecting or storing it. One curl command is enough:

```bash
curl https://api.anthropic.com/v1/organizations/plugin_marketplaces/validate_archive \
    -H 'Content-Type: multipart/form-data' \
    -H 'anthropic-version: 2026-10-21' \
    -H "Authorization: Bearer $ANTHROPIC_API_KEY" \
    -F 'archive=@/path/to/archive'
```

He replaces `/path/to/archive` with the contractor's file and uses an Admin API key with the `read:plugins` or `write:plugins` scope. The limit is 10 requests per minute per organization, shared by both validation endpoints. Only Claude Enterprise organizations have access; Claude Platform (Claude Console) organizations and organizations with HIPAA readiness enabled do not.